A manufacturer's accounting export needs one line per employee: an ID, an email address and what they spent on Claude Enterprise. The developer had expected to join spending against a separate staff spreadsheet to get the emails.

When cost rows from the Usage and Cost Analytics API are grouped by actor (the member behind the spend), each row contains `group.actor.user_id`, `group.actor.email_address` and `cost.amount`. The amount is in minor units of the row's `cost.currency`, such as cents. In the Python SDK, check that the actor exists and is a user before reading its ID:

```python
client = anthropic.Anthropic()

cost_rows = client.beta.organization.analytics.cost.list(
    starting_at="2026-06-01T00:00:00Z",
    actor_types=["user_actor"],
    group_by=["actor"],
    limit=1000,
)

for cost_row in cost_rows:
    actor = cost_row.group.actor
    if actor is not None and actor.type == "user_actor":
        print(f"{actor.user_id}: {cost_row.cost.amount}")
```

This `client.beta` call requires an Admin API key with `read:analytics`.